Six weeks before a customer conference, Gwen's event channel has separate threads for venue, speakers, catering and signage. She spends her evenings copying decisions into a tracker and chasing people about deadlines, and things still slip past her.

This is coordination work, one of the shapes that a standing responsibility takes in Claude Tag. A standing responsibility is a job that Claude carries out in a channel on its own over days or weeks, without waiting for each request. For a launch or event with many threads, Claude reads where decisions land, keeps trackers updated, reminds owners as dates approach, and flags what has slipped.

Gwen writes down her standard process for running the event and gives it to Claude in the channel with automatic replies on, the setting that lets Claude respond without an @-mention. Claude stores the job in the channel's notes.